**Q: Is Anthropic's "Claude for Nonprofits: Moving Your Workflow Beyond Chat" webinar purely watch-and-listen? I assume I'd have to work out on my own where our team should start.**

It is not purely passive, and it helps with that decision. After the demonstrations, attendees open their own Claude and paste in a prompt that the webinar provides. This copy-paste prompt looks at the attendee's own Claude usage and tells them which of their workflows to move past chat first. In the session, moving past chat means adding a Project, a Skill or a Connector to a workflow. Once that exercise was done, the live session was set to open the floor to attendees.